**What exactly does Claude Admin add over Claude User?**

*I'm deciding between `roles/claude.user` and `roles/claude.admin` for our platform lead on Claude Models on Google Cloud (Anthropic managed). Which permissions come only with Admin?*

Three groups of Google Cloud IAM permissions sit in `roles/claude.admin` and in neither of the other two predefined roles:

- Encryption keys: `externalKeys.*`
- Compliance (the Safety Cases API): `complianceReviewCases.*`, `complianceReviewNotices.list` and `complianceReviewItems.get`
- Usage reports: `usageAnalytics.list` and `costAnalytics.list`

The read-only permissions in these groups are Admin-only too. `roles/claude.viewer` carries `get` and `list` permissions on workspace resources, and `roles/claude.user` builds on that set, but neither one holds `externalKeys.get`, `complianceReviewCases.list` or any other entry above. Pick Admin if your lead needs any of these three areas.